**How Thomson Reuters decides whether to trust a model**

Joel Hron, the Thomson Reuters CTO who arrived when the company acquired his startup four years before July 2026, applies a concrete bar to any new large language model (LLM). His team asks whether the model's work can withstand the level of professional review that lawyers apply before relying on it. The questions below restate the four requirements the team has settled on, as described in Anthropic's July 8, 2026 article.

1. **Does it check its own citations?** As part of the CoCounsel Legal system, the company's legal AI platform, the model must validate citations before a human does the final review.
2. **Does it hold steady over long chains of tool calls?** Good context management is required. Thomson Reuters taught an agent to use tools it once offered as standalone software, giving a single agent simultaneous access to hundreds of them. Hron described the "big test for Claude" as how good it is "at making plans and using these tools effectively and correctly."
3. **Does it bring a human into developing the work product?** One-shotting an answer is not what Hron wants for the hardest jobs.
4. **Does it free time for work the team lacked bandwidth for?** Motion drafting, part of the advanced drafting capabilities then under development, involves filings professionals would otherwise "spend days or weeks perfecting." Hron said it "always required far too much context and precision" for earlier models; according to the article, Claude Fable 5 put it within reach.

The model is only part of what makes an answer reliable. Hron attributes trust in a Westlaw legal research answer to decades of curated case law, 2,700+ domain experts worldwide who annotate and enhance it every day, and Thomson Reuters' own evaluations on top of models like Claude. The human professional remains accountable for the end work product.